A student writing her first tool server remembers an early attempt to read the Model Context Protocol (MCP) types. All she wanted to know was which fields a tool call carries, yet she had to dig past the request wrapper and the method string before she found `name` and `arguments`.

Her experience matches one of the problems that SEP-1319, an MCP proposal created on 2025-08-08, set out to fix, under the label "Reduced Clarity". With payloads tied to JSON-RPC methods, developers had to work through the JSON-RPC transport structure in their heads merely to see the core data being exchanged. That raised cognitive load and made the specification hard to read and hard to implement correctly. The remedy was to give each payload its own named definition. For `tools/call`, the proposal defines `CallToolRequestParams`, which she can read on its own to see those two fields.